**Q: Emails per deal at Anthropic, before and after the buying agent?**

For one rep, the count went from about 10 to about six. Carl Johnson, a sales development leader at Anthropic, reported in his September 30, 2026 article that Ojas, one of Anthropic's inside sales reps, used to exchange about 10 emails to close a deal and needed about six once the buying agent was in place. The buying agent is a chat agent built on Claude Managed Agents (beta) that answers prospective customers' questions about pricing, security and data, and hands larger or more complex deals to a rep. Johnson offered these numbers as an example from a single rep, and both figures are approximate.